**Q: We run Claude Code's Remote Control with a `--settings` file. Which failures should I expect to trace back to that file?**

Two messages point at it, and they stop different things.

The first blocks Remote Control itself: `Remote Control did not start, because sessions would skip part or all of the --settings file`. Claude Code refuses to launch because the sessions wouldn't apply everything in the file.

The second affects an individual session later on: `The settings file <file> has changed since Remote Control started, so this session did not start`, where `<file>` is the settings file in question. In that case Remote Control did start, but the file was modified afterward, and the session failed for that reason.